**When `canUseTool` or `--permission-prompt-tool` is never consulted**

If Claude Code denies calls without consulting your `canUseTool` callback or your `--permission-prompt-tool`, move the approval logic into a `PermissionRequest` hook. Even then, certain calls are refused ahead of any hook; `rm -rf ~` in `auto` mode with no covering ask rule is one example. These permission hosts are skipped whenever `permissions.denyInsteadOfPrompting` is `true`, a setting that Claude Code supports from v2.1.319.